**The `/resume` slash command in Claude Code**

`/resume` is a slash command that switches conversations from within Claude Code. It was added in Claude Code 1.0.27, which was released on June 18, 2025. The command is typed at the prompt of a running session:

```
/resume
```

To confirm that an installation is version 1.0.27 or newer, run `claude --version`.